**We haven't moved our MCP tunnel in Claude Enterprise to 3.0.0 yet. I think I know which certificate is unused, so can I have it revoked now and confirm afterward?**

No. On a release before 3.0.0, ask your Anthropic account team for the fingerprint of the certificate authority (CA), and revoke no certificate until you have it. The fingerprint, 64 hexadecimal characters, shows which CA under **Certificates** on the tunnel's page belongs to your install.

A wrong guess takes effect at once. When a CA is revoked, requests fail immediately on any install that still uses it, and they keep failing until an Owner (Owner or Primary Owner) adds the CA again or you replace it.